The ad-manager skill's ad copy rules, in Anthropic's Small Business plugin, include two limits on claims. Claude is told never to state a response time the owner cannot meet, because a line such as "We answer in 15 minutes" becomes a promise the owner will be held to. Claude is also told to avoid superlatives the owner cannot back, since "Best in the county" invites a challenge and reads as noise.